**Auto mode classifier defaults on Bedrock, Vertex AI and Foundry**

The auto mode classifier in Claude Code was changed in version 2.1.236 to use the same defaults as on the Claude API in four situations: on Bedrock, on Vertex AI, on Foundry, and when telemetry is disabled. Severity-scored classification is among those defaults. The changelog lists this as an improvement to auto mode.